# Troubleshooting: a Claude Code MCP task shows a connection, sign-in or error message

**Symptom.** An MCP task, which is a job that an MCP server runs after answering a tool call with a task, shows a status message in its `/tasks` entry or in its closing transcript line.

**Meaning.** Claude Code can't reach the server or the task. As long as the message shows in `/tasks`, the job may still be running, and Claude Code keeps checking. The messages that mention `300s`, along with the ones about server configuration, remain on the entry even after contact returns, so their presence alone doesn't prove that the problem continues.

**Connection lost: reconnect from `/mcp`.**
- `reconnecting…` needs action if it remains.
- `server '<name>' did not reconnect within 300s` calls for a reconnect.

**Sign-in required: sign in from `/mcp`.**
- `needs a sign-in to <server>`
- `server '<name>' asked for a sign-in, and none was accepted within 300s`

**Retries in progress: wait.** Claude Code is retrying when either of these shows:
- `status requests come back with errors; retrying…`
- `the server rejected this task's id; asking again…`

**Errors that never cleared: inspect the server.** The message `status requests to server '<name>' came back with errors, and none succeeded in 300s` is the cue to check the MCP server's health or logs.

**Tracking ended: investigate before retrying.** A transcript line that ends in `outcome unknown.` differs from the others, because Claude Code has stopped following the task. A second call to the tool may repeat the work. First find out from the server what was done, for example by asking Claude to use the server's other tools, and only then decide whether to call the tool again.